The style conventions of Anthropic's math-olympiad skill, lifted from Aletheia samples, accompany the LaTeX template that it uses to present verified proofs. One convention governs typesetting: display math is for the equation a step produces, and inline math is for the algebra getting there. Another governs citation. A named result is cited precisely when it is invoked, as in "(Jacquet–Piatetski-Shapiro–Shalika, 1981)", and not with the phrase "by a well-known theorem".